A platform engineer at a newsroom wrote a dashboard that counts the organization's Claude credentials. It treats every returned entry as live, so the total never drops, even after colleagues remove old keys.

The dashboard reads List API Keys in the Admin API, and that endpoint keeps showing keys that have been deleted. The `status` field tells the entries apart:

* `"inactive"` is reported for a key that has been disabled.
* `"active"` is reported once a disabled key has been re-enabled.
* `"archived"` marks a deleted key, which still appears in the list.

The labels don't match the Claude Console's button names, so the mapping matters: **Disable** produces `"inactive"`, **Re-enable** brings back `"active"`, and **Delete**, which is permanent, yields `status: "archived"`. Grouping entries by `status` lets the dashboard report disabled and deleted keys separately.